An executor for a grant-finding assistant receives three calls from Claude in a single turn: `left_click`, `list_tabs` and `screenshot`. The click opens a funder's page in another tab. The developer's shortcut is to collect all page changes and report them once, on the final result.

The browser use tool (`browser_toolset_20260801`) expects something else in a batch. The `browser_state` block, which carries the tab inventory and any `state_changes`, belongs on the result of the call during which the change happened. Here the click's result gets the block with the `tab_opened` entry.

The `list_tabs` result needs a block of its own too, although the click's result already reported the same tabs. That holds for every successful tab-management result (`new_tab`, `switch_tab`, `close_tab`, `list_tabs`), whose content is exactly one `browser_state` block. On the `screenshot` result the block is optional if nothing changed.